**I set `OTEL_RESOURCE_ATTRIBUTES` for Claude Code and now those keys show up as labels on every metric datapoint. Did I misconfigure something?**

Nothing is misconfigured. `OTEL_RESOURCE_ATTRIBUTES` is a standard OpenTelemetry variable that Claude Code supports, and by default Claude Code attaches its keys to metric datapoint labels. To keep those keys off the labels, set `OTEL_METRICS_INCLUDE_RESOURCE_ATTRIBUTES` to `false`:

```bash
export OTEL_METRICS_INCLUDE_RESOURCE_ATTRIBUTES=false
claude
```

An `export` like this lasts for the current terminal session. For it to apply every time `claude` runs, put the variable under the `env` key in `~/.claude/settings.json`. Left unset, it defaults to including the keys.